Every check by a billboard-advertising monitor should begin with a picture of the client's campaign page, so its developer tries to guarantee this by setting `tool_choice` to type `tool` and naming `screenshot`. The Claude API answers with `invalid_request_error`. Naming `browser`, the toolset as a whole, gives the same result.

The monitor uses the browser use tool (`browser_toolset_20260801`), which is a client toolset: one entry in `tools` that gives Claude 27 member tools by default, `screenshot` among them. Client toolsets don't support forcing through a `tool_choice` of type `tool`, whether it points at the toolset or at any one member. The rejection happens during validation, before Claude runs.

The developer removes that `tool_choice` from the request and writes the desired first step into the prompt as an instruction. Narrowing which members Claude has at all is done separately, through `configs` on the toolset entry.